To build a test set, a bike-sharing company wants last quarter's inputs and outputs from its email-triage service. The service authenticates to the Claude API with an API key, and its prompts were first tried out in Claude Console. It kept no logs, so a developer hopes to download the history with the organization's Compliance Access Key.

The Claude Compliance API does not hold that text. It excludes prompt text and model responses from Claude Console and from Claude API workloads authenticated with an API key. One exception exists: a flagged message, which the Safety Cases API returns. That covers flagged messages and not the service's general traffic.

The Compliance API's content endpoints serve Claude Enterprise data only, such as chats, files and projects. A future test set has to come from requests and responses that the triage service records itself.